An EFS platform is a company that serves Claude to its own end customers through Amazon Bedrock and offers them Enterprise Frontier Safeguards (EFS). With EFS, the prompts and responses that are retained sit in storage controlled by the customer. Two limits come with the offer. The platform steps apply only to the models that EFS covers, and traffic that includes protected health information (PHI) must never be sent under EFS.